A developer at a catering company is chasing an odd answer that an internal menu-costing assistant gave last week. He heard that, since the organization joined a safeguards beta on Claude Platform on AWS, copies of prompts and replies may be kept, and he hopes to browse them like a log.

Being kept doesn't make a copy readable. With access to Enterprise Frontier Safeguards (EFS), which is in beta, workspaces configured to retain data may keep copies of API requests and responses, in Anthropic-managed storage or the company's own bucket. His team can read a copy in only two cases: it has connected **Safety Case and Transcript storage**, or Anthropic flags that copy for the team's review. If neither applies, the menu-costing exchange isn't available to him this way, even when a copy exists.